# How to filter and page through effective spend limits with curl

The Claude API's List Effective Spend Limits endpoint (`GET /v1/organizations/spend_limits/effective`, beta organization API) reports members' resolved spend limits and period-to-date spend. It works for Claude Enterprise organizations only, not Claude Console organizations. Four optional query parameters shape the report.

**1. Choose the periods.** Add `period[]` once for each period you want: `daily`, `weekly` or `monthly`, with at most 3 items. Leave it out to get a row for every period in which each member resolves a limit.

**2. Choose the members.** Add `user_ids[]` with tagged user IDs, which begin with `user_`. A request accepts up to 100 of them.

```bash
curl -G https://api.anthropic.com/v1/organizations/spend_limits/effective \
    -H 'anthropic-version: 2026-10-21' \
    -H "Authorization: Bearer $ANTHROPIC_API_KEY" \
    --data-urlencode 'period[]=daily' \
    --data-urlencode 'period[]=monthly' \
    --data-urlencode 'user_ids[]=user_01WxYzAbCdEfGhJkMnPqRsTu'
```

**3. Set the page size.** `limit` counts members, not rows. It runs from 1 to 1000 and defaults to 20. All of a member's period rows stay on one page, so the `data` array can be longer than `limit`.

**4. Fetch the next page.** Each response has `next_page`, which is a string or null. When it is a string, send it unchanged as `page`; it is an opaque cursor, not a page number.

```bash
curl -G https://api.anthropic.com/v1/organizations/spend_limits/effective \
    -H 'anthropic-version: 2026-10-21' \
    -H "Authorization: Bearer $ANTHROPIC_API_KEY" \
    --data-urlencode 'limit=100' \
    --data-urlencode "page=$NEXT_PAGE"
```

Here `NEXT_PAGE` holds the `next_page` value from the preceding response. When `next_page` is null, there is no cursor left to send.